The numbers 14 through 18 tell a client which kind of media it has received from a Zoom meeting, webinar or Video SDK session. A message of type 14 holds audio and 15 holds video. Type 16 is share, 17 is transcript and 18 is chat. These are the media data types of Zoom RTMS, the WebSocket streaming flow whose lifecycle is described in the partner-built Zoom plugin for Claude.